**One connection for every Claude surface**

A person who uses Claude in a browser, on a phone, in Cowork, in Claude Desktop and in Claude Code may want the same tool reachable in all five. Connecting the tool a single time is enough, with no additional setup on the other surfaces, provided that the connection is a remote connector, the type that links Claude to a tool through the web.